**To turn a tool on for Claude, can't I just set its `defer_loading` from `true` to `false` on the next request? The definition stays identical.**

No. On Claude models with preserved thinking, switching `defer_loading` in either direction counts as changing `tools`. A changed `tools` array can make the thinking after it invalid, so the request fails the prefix check (the test that earlier content is unchanged) and can get a 400 error. Leave the flag alone and offer the tool by name in a `tool_addition` block of a system message, with the beta header `inline-tools-2026-09-15` or `mid-conversation-tool-changes-2026-07-01`.

Watch the initial declaration too. At least one tool must be left non-deferred. If every tool has `defer_loading: true`, the Claude API request can be rejected with a 400 error that names `defer_loading`.